**Briefing: equity in fellowship review at Brian Impact Foundation**

**The problem.** Anthropic's case study describes Brian Impact Foundation, a nonprofit that funds technology-driven solutions to social problems, as a lean team of just 13 people managing millions of dollars in grants. Project director Soomin Syd Kim said that even when reviewers try their best to go through every candidate equitably, "you run out of time and resources."

**The tool.** The foundation's Claude-powered platform, BEES (Benevolence Enhancing Expert System), serves two use cases. One is identifying people who might become fellowship candidates. The other is reviewing the applications for fellowships.

**The method.** BEES starts on the open web, where it collects varied data about social problems and innovation. Claude receives that data raw. It pulls out information on potential candidates, summarizes the contents, and analyzes the data's quality, structure and type. Information that meets a certain quality threshold is then organized by Claude around the criteria the foundation applies when it assesses applicants.

**The effect on depth.** Faster application review with Claude let the team study every applicant deeply. According to Kim, the number of reviews for each candidate tripled.

**The foundation's assessment.** Kim said the partnership with Anthropic helped the 13-person team discover a larger number of fellowship applications and review every one more thoroughly. She said this enables the foundation to increase equity in its fellowship application process.